`datetime.now()` is what the example host in `anthropics/commerce-agents` uses for the current time, and it reflects the server's clock rather than the user's. The commerce-builder plugin's `/scaffold-commerce-agent` command therefore says a scaffolded shell should put the user's IANA time zone on the session context as `timezone`, or alternatively supply a time-zone-aware `now`.